# Why an Agent's Requests Grow, and Three Ways to Shrink Them

An AI agent built on the Claude API works in a loop. Each time Claude uses a tool, the agent sends Claude a new request, and that request repeats every tool call and tool result that came before it. The tenth request is therefore larger than the ninth, and the fiftieth is larger still. Claude's context window sets the limit: a long task can be finished only if every request stays smaller than that window.

Three features reduce request size. They are not interchangeable, because each removes a different kind of content from what Claude reads.

- **Tool search** reduces tool definitions, the text that tells Claude what each tool does.
- **Context editing**, which is in beta, reduces tool results that Claude has no further need for.
- **Programmatic tool calling** reduces tool results that Claude had no need to read in the first place.

The order of adoption follows from the agent itself. Find where its tokens go, adopt the feature that addresses that content, and afterward add either of the other two if it fits as well.

Some agents benefit from all three at once, and the features can be combined because their savings come from different places. Consider an agent that investigates why more payments are failing in an online store made of small programs called services. Tool search keeps most of its 60 tool definitions away from Claude, context editing clears the logs that Claude has finished with, and programmatic tool calling passes along only the 3 services that fail most.